**Headers of the Archive a Memory Store endpoint**

Archive a Memory Store, the beta Claude API endpoint at `POST /v1/memory_stores/{memory_store_id}/archive`, lists three headers, each marked optional:

- `anthropic-version`, a string
- `anthropic-beta`, an array of AnthropicBeta values
- `anthropic-workspace-id`, a string

The endpoint archives a memory store, a named container for agent memories scoped to a workspace, and that action can't be undone. Example requests set the first two headers to `2026-10-21` and `agent-memory-2026-07-22` respectively.